**`isDesktopExtensionEnabled` in Claude Desktop on 3P**

`isDesktopExtensionEnabled` is the key that decides whether installed desktop extensions (`.mcpb` files) load in Claude Desktop on third-party (3P). While it is `false`, its default, they don't load. The key appears as the **Allow desktop extensions** switch in the Enterprise Admin Console and in the in-app configuration window. That switch looks off even when the key is only unset. To store an explicit `false`, an administrator turns the switch on, turns it off again, and saves the changes.